# Choosing how to start a Managed Agents session

A Claude Managed Agents session can be created empty or seeded through `initial_events`, an optional array of events on the create request. The right choice depends on what is known at creation time.

**The task is not known yet.** Omit `initial_events`. The session is registered as `idle`, nothing runs, and sandbox provisioning waits until the session needs one. Code that builds the list dynamically can pass an empty list, which counts as leaving the field out.

**The task is a plain instruction.** Seed one or more `user.message` events. The array holds up to 50 events.

**The task is defined by an outcome.** Put a single `user.define_outcome` event, including its `rubric`, in `initial_events`. That one create request replaces the two-step sequence of creating the session and then sending the event. A second `user.define_outcome` in the list returns 400, and so does one that lacks a `rubric`.

**The task comes with many files.** Count the file-sourced `document` content blocks over all seeded events together, because more than 100 returns 400. The request body must also stay within 32 MB, since a larger one returns 413.

**The plan was to seed a `system.message`.** Sessions do not allow it. That event type is accepted in the `initial_events` of a scheduled deployment, while a session's list is limited to `user.message` and `user.define_outcome`. The system prompt is configured in the agent's `system` field, and a session can override it for that session only by passing `agent` in the `agent_with_overrides` form.